The plant manager at a new site opens a report produced overnight and finds no picture of the shop, only a single sentence. She had hoped one would be drawn automatically.

That is how the `daily-production-report` skill in Claude for Manufacturing is written. With no floor layout on file, the report gives one line saying so and explaining how to set one up. An unattended run never sets up, edits or re-maps a layout, and it never draws a guess. She starts setup by attaching a floor plan or asking for a floor view, then confirming the matches.

Once a layout exists, the colours follow the `OEE thresholds` line in the plant's profile; OEE is the measure reported with its availability, performance and quality components. Until the plant confirms that line, the defaults are used and the legend says so.